**Q: I'm new to Claude Desktop 3P and use Claude on our intranet wiki all day. Is there a list where I can mark the wiki as fine so the built-in browser stops asking before each click?**

Yes. Open **Settings > Desktop app** or **Settings > Code** and add the site under **Allowed sites**. Claude Desktop normally asks before each action on a private-network site, and this entry stops those questions for that site.

It works in Code sessions and in tasks that aren't threads of a project with a project chat. It doesn't apply in a scheduled task's run. It also depends on your organization's configuration: if the key `mcpPersistentAlwaysAllowEnabled` is `false`, adding the site won't stop the questions.